# Worked example: evaluating an upgrade from Claude Sonnet 4.6 to Claude Fable 5.2

A developer runs a Go service that drafts long research reports with Claude Sonnet 4.6. Before trying Claude Fable 5.2, a model built for demanding reasoning and long-horizon agentic work, she works through three items.

**Step 1: estimate the cost.** Claude Fable 5.2 (`claude-fable-5-2`) costs $8 USD per million tokens (MTok) of input and $40 USD per MTok of output. Her trial needs about 5 MTok of input and 0.5 MTok of output.

- Input: 5 × $8 = $40
- Output: 0.5 × $40 = $20
- Total at these rates: $60

The same arithmetic would hold for Claude Mythos 5.2 (`claude-mythos-5-2`), which launched alongside it on November 9, 2026, at the same price.

**Step 2: record how the current model behaves.** Text from Claude Sonnet 4.6 carries Anthropic's text watermark on supported platforms, as does text from Claude Opus 4.7 and Claude Mythos 5. Her service sets a non-default `temperature`, so its Claude Sonnet 4.6 output might not be watermarked. A non-default `top_p` or `top_k` would have the same effect on that model.

**Step 3: prepare to tell errors apart.** She updates to the latest version of the Go SDK to get error codes, which were added on November 4, 2026. Each API error now includes the API's error code, message, and details, so her code can handle one specific cause without reading the response body. In Go each error code is a constant, while the other SDKs give each code its own exception class.